**Paths, facts, and classifiers in a Claude Approvals rule**

A rule in Claude Approvals, which is in public beta for Team and Enterprise organizations, decides who has to approve a pull request from three kinds of input:

- **Paths** are the files that the pull request changes.
- **Facts** are details of the pull request itself, for example how many lines changed or who opened it.
- **Classifiers** supply the answer to a question about the change.

A classifier is the one to use for anything that paths and facts can't express.